Can you use the Claude Files API to get back a PDF you uploaded last week? No. Uploads are meant to be referenced by `file_id` in requests, and asking to download one ends in a 400 error. Only outputs are retrievable, meaning files produced by skills or by the code execution tool, such as a chart made from a dataset. The way to tell the two kinds apart is the file's metadata, where a retrievable file shows `"downloadable": true`.